Hiro's IDE plugin assumes that every tool reply holds finished content. A newer server answers with a question for the user, and his parser finds no content to show. Older servers he supports still send plain results.

This is the case that `resultType` handles in the Model Context Protocol (MCP) proposal SEP-2322, "Multi Round-Trip Requests" (created 2026-02-03, Final). Because methods like `tools/call` can now return more than one kind of result, the proposal adds the field to `Result`:

```typescript
export interface Result {
  _meta?: MetaObject;
  resultType: ResultType;
  [key: string]: unknown;
}
```

The client should parse `resultType` to decide what kind of result the message contains. When the field is missing, the client should assume `"complete"` for backwards compatibility, so Hiro's plugin keeps treating older servers' replies as final content. Authoritative requirements are in the current MCP specification, which may differ from the finalized SEP.